The library design rules in `CLAUDE.md`, the contributor guide of the anthropic-sdk-typescript repository, cover helpers, which the guide defines as hand-written public code built on the generated client. A helper that makes requests hangs off the resource it belongs to. The same rules address immutability: something presented as immutable can't be changed by the caller, so the library doesn't hand out a reference that would let the caller change it.